**`tools` and `messages` in a text editor follow-up request (Python)**

In the Claude Messages API request that returns a text editor tool result, `tools` holds the same definition as in the first call. The `messages` list contains the earlier conversation, then the assistant turn with its text and `tool_use` blocks, then a user turn with the `tool_result`.

```python
client = anthropic.Anthropic()

response = client.messages.create(
    model="claude-opus-5-6",
    max_tokens=1024,
    tools=[{"type": "text_editor_20250728", "name": "str_replace_based_edit_tool"}],
    messages=[
        # Previous messages...
        {
            "role": "assistant",
            "content": [
                {"type": "text", "text": "Let me fix that for you."},
                {
                    "type": "tool_use",
                    "id": "toolu_01PqRsTuVwXyZAbCdEfGh",
                    "name": "str_replace_based_edit_tool",
                    "input": {
                        "command": "str_replace",
                        "path": "primes.py",
                        "old_str": "    for num in range(2, limit + 1)",
                        "new_str": "    for num in range(2, limit + 1):",
                    },
                },
            ],
        },
        {
            "role": "user",
            "content": [
                {
                    "type": "tool_result",
                    "tool_use_id": "toolu_01PqRsTuVwXyZAbCdEfGh",
                    "content": "Successfully replaced text at exactly one location.",
                }
            ],
        },
    ],
)
```